An eval for a Claude-powered app, as the `claude-api` skill's `/claude-api build-eval` command defines it, has three parts. The first is a set of input examples. The second is a way to run the app against each input, known as the runner. The third is a way to grade each output. For a classifier, this could mean sample messages, a script that passes each one to the app, and a method for scoring the labels that come back.